When an upload of a new skill version to the Claude API fails, the HTTP status alone may not distinguish the cause, since five endpoint-specific codes share status 400. The failure may also be one of the general HTTP errors common to every method. For errors particular to the beta Create Skill Version endpoint (`POST /v1/skills/{skill_id}/versions`), the identifying code is in the response body, at `error.details.error_code`.